**Q: Our study has a few oddities, like an imaging core lab and a round-the-clock contact line, and I can't tell where they'd fit. Does Anthropic's clinical-trial-protocol skill have a place for leftovers like these?**

It does: Section 10.13 Additional Considerations. The clinical-trial-protocol skill in Anthropic's life-sciences repository uses it for study-specific operational details not covered elsewhere, with examples such as biospecimen handling and imaging core lab procedures.

Emergency procedures belong there too, if applicable: 24/7 emergency contact information for the study team, emergency unblinding procedures, and management of medical emergencies related to the intervention. A third part states any special equipment, facilities or certifications the study requires. The skill's example wording is "Sites must have capability for 24-hour monitoring for first infusion."